**Summaries for ranking, chunk text for answering**

Ranking and answering draw on separate metadata fields in the Claude Cookbook guide on retrieval augmented generation (July 2, 2024). While choosing documents, Claude sees `result['metadata']['summary']`. Once the choice is made, the summaries are set aside, and the heading and body of each chosen chunk (a piece of the knowledge base) go into the context for the answer:

```python
chunk = result["metadata"]
new_context += (
    f"\n <document> \n {chunk['chunk_heading']}\n\n{chunk['text']} \n </document> \n"
)
```

One `<document>` block is produced per chunk. This assembly happens in the Python function `retrieve_advanced`.